A Google Tag Manager container can hold conversion tags from several platforms: Meta, LinkedIn, TikTok and Microsoft UET event tags, GA4 events, and Google Ads conversion and Conversion Linker tags. Checking every one of these, together with the trigger each fires on, is handled by a skill in PaidSync's Claude marketplace plugin, Google Tag Manager Skills by PaidSync.ai, called gtm-conversion-tags-check.